**`advisor-tool-2026-03-01` or `advisor_20260301`: which string is correct?**

*I've seen both for Claude's advisor tool and assumed one was a typo.*

Neither is a typo. They are two separate identifiers that carry the same date in different formats, and a Messages API request needs both.

* `advisor-tool-2026-03-01`, with hyphens, is the beta header. Include it on your requests while the advisor tool is in beta. In the Python SDK it goes in `betas`.
* `advisor_20260301`, with an underscore and a compact date, is the tool type. It goes in the entry that you add to the `tools` array, whose name is `advisor`.

```python
betas=["advisor-tool-2026-03-01"],
tools=[
    {
        "type": "advisor_20260301",
        "name": "advisor",
        "model": "claude-opus-5-6",
    }
],
```

The tool's `model` field names the advisor, the higher-intelligence model that the main model consults for guidance.